**What's the right way to package our release procedure so a Claude Agent SDK agent can run it again and again?**

Make it a user-invocable skill. For reusable workflows such as deploy, review, or release, that is the matching feature in the Claude Agent SDK. A skill is a markdown file at `.claude/skills/<name>/SKILL.md`, and you configure it with two options: `settingSources`, through which skills are discovered on the filesystem, and `skills`, which controls what the main agent can invoke. In TypeScript the options look like this:

```typescript
options: {
  settingSources: ["user", "project"],
  skills: "all"
}
```

You can pass a list of skill names instead of `"all"`. Skills can't be registered from code, and a `tools` list, if you pass one, needs `"Skill"` in it.